An approval card can appear in Claude for M365 during a tool call whose OpenTelemetry span says `auto_accept`. One cause is a script, run through `execute_office_js`, that reaches a mailbox search lacking the user's permission or a step that the add-in regards as a security risk. Another is a pending write by the Outlook tool `update_writing_style` or `set_appointment_recurrence`. The `tool.accept_decision` value reflects only what was required at tool start, so these later prompts don't alter it. All of them remain possible when the permission mode is "Skip all permissions".